A solar installer's quoting tool has collected a pile of material that its developer wants Claude to draw on: a write-up on roof surveys, a program that checks a quote's totals, a proposal template and the layout of the customer database. He isn't sure that such different things belong together.

They can all go in one Agent Skill, a directory that Claude uses when relevant. Beyond the main `SKILL.md` file, a Skill's Level 3 content comes in three types:

- **Instructions:** additional Markdown files with specialized guidance and workflows. The roof survey write-up goes here.
- **Code:** executable scripts, like `fill_form.py` or `validate.py`, that Claude runs using bash. The totals checker is one.
- **Resources:** reference materials such as database schemas, API documentation, templates or examples. This covers the template and the schema.

On supported models such as `claude-haiku-5-5`, Claude opens each file only when it is referenced.